**If I shut off Claude Tag for our organization, people can still DM Claude in Slack, right? There's a separate Direct messages setting.**

No. Turning Claude Tag off also turns off direct messages. The control is the **Enable Claude Tag in Slack** switch at the top of the Claude Tag admin page, `claude.ai/admin-settings/claude-tag`. **Direct messages** does appear as its own organization-wide setting near that switch, but switching Claude Tag off takes DMs with it, so tell members who message Claude one-to-one before you flip it.

Turning Claude Tag off is a different action from disconnecting a workspace. Disconnecting happens under **Connected workspaces** on the **Slack** page and permanently deletes that workspace's Claude data.